**Ninety percent of our usage is a fixed recap and ten percent is open chat. Does the majority decide the label?**

No. The promptable or non-promptable classification is made for each offering in a product separately, so the recap's status doesn't extend to the chat. The fixed recap, where only you write Claude's instructions and the product enforces that, is non-promptable. The open chat, where end customers (your own customers) ask in their own words and get open-ended output, is promptable.

If you offer Enterprise Frontier Safeguards (EFS) or, on certain models, zero data retention (ZDR), apply the result to each offering. For the chat, every end customer has to be eligible when you first serve them with EFS, and ZDR eligibility follows the same rule.